**Dependencies in the SDK v2 template package.json**

The template package.json in Anthropic's mcp-builder guide for v2 of the Model Context Protocol (MCP) TypeScript SDK declares five runtime dependencies, and it lists `@modelcontextprotocol/client` at `^2.3.1` among the dev dependencies. A server that only uses stdio can drop `express`, `@types/express` and the two adapter packages, `@modelcontextprotocol/express` and `@modelcontextprotocol/node`.

```json
"dependencies": {
  "@modelcontextprotocol/express": "^2.0.2",
  "@modelcontextprotocol/node": "^2.1.1",
  "@modelcontextprotocol/server": "^2.3.1",
  "express": "^5.1.0",
  "zod": "^4.2.0"
}
```